**Configuring an HTTP client for the Claude Enterprise Analytics API**

*I'm writing a small wrapper and want to set the URL prefix and default headers once. I plan to test with cURL first. What goes in?*

The endpoints of the Claude Enterprise Analytics API live under this prefix:

```
https://api.anthropic.com/v1/organizations/analytics/
```

A cURL request needs two headers. The first, `x-api-key`, carries your Analytics API key, meaning the Enterprise Admin API key with the `read:analytics` scope that the primary owner creates in claude.ai. The second is `anthropic-version`, which names the API version. Include both in your cURL tests.

Check which key you load into the wrapper, because a Console Admin API key (`sk-ant-admin01-...`) cannot call this API. Request examples, parameters and response schemas are in the Claude Enterprise Analytics API reference.